A developer inherits a help desk ticket summarizer. The handover notes say that the organization long ago opted out of global routing so that Claude would run in the US. He wonders if he must now edit every API call to preserve that arrangement.

No code changes or other action are needed. Organizations with the legacy opt-out had their workspaces migrated automatically to Claude Platform's data residency controls:

| Legacy setting | New equivalent |
| --- | --- |
| Global routing opt-out (US only) | `allowed_inference_geos: ["us"]`, `default_inference_geo: "us"` |

The first setting limits which inference locations the workspace can use, and the second is the fallback when a request omits `inference_geo`. All requests made with the workspace's keys continue to run on US-based infrastructure. Pricing for legacy models is unaffected by the migration.